`client.beta.sessions.resources.delete` detaches a resource, such as an attached file, from a Claude Managed Agents session. The Ruby SDK method needs two identifiers and takes them in different ways. The resource ID, the value prefixed `sesrsc_`, is the positional argument. The ID of the session that holds the resource is supplied through the `session_id:` keyword.

```ruby
# Detach a resource
client.beta.sessions.resources.delete(resource.id, session_id: session.id)
```